The observability team at a ride-sharing startup wants a script that configures where Claude telemetry is exported and then tests the setup. Its policy names a single workspace ARN, and the calls fail.

On Claude Platform on AWS, these export targets are telemetry destinations, with routes under `/v1/organizations/telemetry_destinations`:

| Method and path suffix | IAM action |
| --- | --- |
| `POST` | `CreateAccountTelemetryDestination` |
| `GET` | `ListAccountTelemetryDestinations` |
| `GET /{id}` | `GetAccountTelemetryDestination` |
| `POST /{id}` | `UpdateAccountTelemetryDestination` |
| `DELETE /{id}` | `DeleteAccountTelemetryDestination` |
| `POST /{id}/test` | `TestAccountTelemetryDestination` |

These `aws-external-anthropic` actions are account-scoped, so a workspace ARN has no effect and the statement needs `Resource: "*"`. A destination can export telemetry from every workspace in every region, so the create and update actions belong only with principals trusted with all of it. All six are CloudTrail Management events (control-plane operations).